**I just cloned anthropic-sdk-python and it looks huge. Did people really write all of this by hand?**

No. Most of the Anthropic Python SDK is produced by a code generator from the OpenAPI spec. Hand-written code sits on top of that generated layer: helpers, tool runners, credentials and middleware. According to the repository's CLAUDE.md, three directories are hand-written and never touched by the generator:

- `src/anthropic/lib/`
- `examples/`
- `tests/lib/`

A change inside one of those three directories is therefore outside the reach of code generation, since the generator does not write to them.